**Q: I'm new to rolling out the Claude add-in for Office. How do I get an add-in file that points at our own cloud instead of Anthropic's API?**

Use the `/claude-for-msft-365-install:manifest` command from the claude-for-msft-365-install plugin, which lives in Anthropic's anthropics/financial-services repository on GitHub. It produces the add-in's manifest XML with your organization's cloud configuration already baked in. The work is done by a script, `scripts/build-manifest.mjs`, which fetches the canonical manifest and appends your settings to the taskpane URL. Install the plugin first, then run the command inside the session:

```bash
claude plugin marketplace add anthropics/financial-services
claude plugin install claude-for-msft-365-install@claude-for-financial-services
```